The treasurer of an investment club asked Claude, "Compare these 5 companies and tell me which is best." When members questioned the pick, he couldn't explain it. That prompt produces a black-box analysis whose underlying data and logic can't be verified.

A step-by-step approach fits his need. He breaks the financial analysis into discrete steps and has Claude stop after each:

```
Let's analyze these companies step by step. First, pull their P/E ratios. Show me the results before proceeding to the next metric.
```

P/E is the price-to-earnings ratio. Each step becomes a checkpoint where he can verify data accuracy, check calculations and adjust the methodology, instead of discovering problems only in the final result. He also follows Claude's reasoning at every stage. The method is particularly valuable when several data sources are involved or when calculations build upon each other.